**Invariant I3 in validate-plugins**

I3 is the description rule among the invariants of `validate-plugins`, the CI action for Claude plugin marketplace repositories in anthropics/claude-plugins-community. It requires a plugin's `description` to be 10–2000 characters long and to have no leading or trailing whitespace. I3 is among the codes in the default `warn-invariants` value, `"I1 I3 I5 I8"`, so by default a violation is a warning instead of an error.